Teachers at a secondary school swap classrooms through a Java timetable assistant. When a room code is mistyped, the lookup throws, and Claude receives the exception's terse message. The developer searched for a callback between the failure and the next request and found none.

None exists at present. The Java SDK's tool runner, the beta helper that executes Claude's tool calls, does not currently support intercepting tool errors before they are sent. Any exception thrown from a tool's function is caught by the runner and automatically becomes a tool result with `is_error: true`, carrying the message without the stack trace.

Control over the content sits inside the function. Wrap the lookup in `try`/`catch` and return text of your own, such as "No room with that code; valid codes look like B-204." Log the exception in the same catch block, since the Java SDK doesn't log a failed tool.